Debugging a slow "draft my cover note" action in a freelance-gig marketplace means flipping between two unrelated traces: one from the app and one from Claude. The engineer wants the Claude work shown inside the app's own trace.

By default, the OpenTelemetry spans that the Claude API emits sit in their own traces. They nest under an application's spans when the request carries trace context in the W3C `traceparent` header, which is where the API reads each request's trace context.

The header also has a sampled flag that affects what gets emitted. If the flag is off, the Claude API doesn't emit that request's span or any of the spans under it. Once the marketplace starts sending `traceparent`, requests that its tracing marks as unsampled will produce no API spans.